# Side by side: a command hook and a prompt hook in Claude Code

Claude Code hooks can apply a fixed rule or ask for a judgment. Two configurations show the difference.

**A rule.** This command hook launches a script when Claude uses `git`. The `matcher` picks the `Bash` tool, and the `if` field on the handler restricts it by command:

```json
{"hooks": {"PreToolUse": [{"matcher": "Bash", "hooks": [{"type": "command", "if": "Bash(git *)", "command": "\"$CLAUDE_PROJECT_DIR\"/.claude/hooks/check-git-policy.sh"}]}]}}
```

**A judgment.** This prompt-based hook runs no shell command. A Claude model receives the prompt and the hook's input data and returns a JSON decision:

```json
{"hooks": {"Stop": [{"hooks": [{"type": "prompt", "prompt": "Check if all tasks are complete. If not, respond with {\"ok\": false, \"reason\": \"what remains to be done\"}."}]}]}}
```

If the verdict is `"ok": false` because requested tasks are still open, Claude is given the `reason` and carries on working.

**Could the `Stop` hook borrow the `if` field?** No. The field is supported on `PreToolUse`, `PostToolUse`, `PostToolUseFailure`, `PermissionRequest`, `PermissionDenied` and `PreSkillShellCommand`. `Stop` isn't one of them, so the hook would cease to run.

**Does either hook replace permissions?** Neither does. The `if` filter in the first is best-effort: Bash input that Claude Code can't divide into subcommands causes the hook to run with the pattern ignored, and enforcing an allow or deny is the job of the permission system. For prompt hooks, an `"ok": true` verdict makes Claude Code proceed as though the hook weren't there, which leaves permission prompts in force.